**Cowork in the cloud and Claude Tag transcripts**

Remote session transcripts, one category of data accessible through Anthropic's Compliance API, come from two places: Cowork in the cloud and Claude Tag. They have no default retention period. This sets them apart from local session transcripts, which come from sessions on users' machines and are stored for 6 years by default.